**Q: We run Claude Code against Bedrock on AWS GovCloud. After upgrading, long file writes appear bit by bit while Claude is writing them. Is that expected, and is it optional?**

It is both expected and optional. Claude Code 2.1.346 changed Bedrock on AWS GovCloud to show long file writes as they're made. The change applies where `ANTHROPIC_BEDROCK_BASE_URL` names the GovCloud host, so check that variable if you want to confirm that your setup meets the condition.

To turn the behavior off, set:

```
CLAUDE_CODE_ENABLE_FINE_GRAINED_TOOL_STREAMING=0
```

Note that the value is `0` on a variable named with ENABLE, which disables the feature.